A graphic designer who supports a banking team flips through the near-final slides. Two headings use different shades of blue, the dates are written in two styles, a text box sits slightly off its neighbors, and a stray bit of text is stranded by itself. She wants to know how these rank against the bankers' other comments.

The ib-check-deck skill, which ships in the Pitch Agent plugin in Anthropic's anthropics/financial-services repository, classifies all four as Minor, its level for polish items:

- Font/color inconsistencies
- Date format variations
- Spacing/alignment issues
- Orphaned text

Minor is the lowest of the skill's three severity levels. It falls below Important issues, which should be fixed, and Critical issues, which must be fixed before client delivery. In the skill's Deck Check Report template, the Minor Issues section holds Formatting entries, each with the issue type, the slide, and a description and fix.